Fifty books per month, up from five, is the delivery capacity that Anthropic's case study reports for one manga localization business after it began using Claude. That 10x improvement belongs to Orange, a manga startup that automates complex translation tasks in order to deliver English-translated digital manga to a global audience while keeping character voices intact.